How Claude Managed Agents become self-learning systems was the question behind one of the sessions at Code w/ Claude 2026. The answer that the session gave rested on a pair of mechanisms: memory, and dreaming, which verifies and enriches that memory between sessions. Both mechanisms appear in the title of the talk, which was "Memory and dreaming for self-learning agents."